**Keeping daily results after migrating from Claude Enterprise reports**

Daily buckets came automatically from the legacy Claude Enterprise `usage_report` and `cost_report`, since their `bucket_width` parameter fell back to `1d`. In the beta Usage and Cost Analytics API, bucketing is opt-in, and a request that sets no width returns totals for the whole range. The allowed width values are unchanged, but the parameter has a new name, so a migrated daily query sends `time_bucket_width`:

```
GET /v1/organizations/analytics/usage?starting_at=2026-09-01T00:00:00Z&ending_at=2026-09-08T00:00:00Z&time_bucket_width=1d
```